**"Who is asking me this?"**

Lena designs an internal assistant for a property management firm. It connects to several tool servers at once, and staff complain that a box sometimes pops up asking for a unit number with no hint of where it came from.

Those pop-ups are elicitation requests, which the Model Context Protocol (MCP) lets a server send when it needs input from the user mid-request. In protocol version `2026-07-28`, clients display them with clear context on three points: which server is asking, why the information is needed, and how it will be used.

The `elicitation/create` request gives Lena two parts to work with. Its `message` explains the purpose in words, so she shows it above the form. Its `requestedSchema` provides structure and validation, so she builds the input fields from it. She also labels each dialog with the server that sent the request.